Devon maintains shared tooling for a games studio. He set an environment variable to pick one model for all helper agents, yet after an update one helper runs on the model written in its own definition.

This follows a change in Claude Code 2.1.251. `CLAUDE_CODE_SUBAGENT_MODEL` used to override everything. That version changed it to set only the default model for subagents, the workers that run inside a session. Two things take precedence over it: an agent definition's `model:` entry and an explicit per-spawn model, meaning one named when the subagent is started.

Devon's helper has a `model:` entry, so that entry wins. He can remove it to let the default apply. Version 2.1.257 later added `CLAUDE_CODE_SUBAGENT_MODEL_FORCE`, which applies `CLAUDE_CODE_SUBAGENT_MODEL` (or the main model) to every subagent and ignores per-spawn and agent-definition model overrides.